**Twenty files, 30 MB, 10 MB: giving Claude reference material**

When Claude needs material that is not in the Google Doc, Sheet, or Slides deck you are editing, attach it to your message as a reference file. Images are capped at 10 MB each and documents at 30 MB each, with no more than 20 attachments in one message. These are the attachment limits of the Claude for Google Workspace sidebar (beta), where Claude reads the attached material together with the open file.